A task that starts in the browser, spans several tabs and is then picked up again in another Claude app is the workflow Anthropic describes for one of its products. The conversation can continue in any of three places: the desktop, mobile and web apps for Claude. The product that lets a user hand Claude such a browser task is Claude in Chrome.